**The plugin.json upload error on claude.ai**

When you upload a zipped Claude plugin on claude.ai, you may see this message:

```text
plugin.json must be at .claude-plugin/plugin.json at the zip root (or inside a single top-level directory)
```

It has two possible causes. Either the manifest, `.claude-plugin/plugin.json`, is nested more than one folder deep in the archive, or other files sit beside the plugin folder. To fix it, rebuild the zip so that it holds the plugin folder as its single top-level entry, or holds the folder's contents directly.